**Is the default level the right one for a Claude Fable 5.2 workload?**

Whether a workload needs more or less thinking than the default is settled by the developer's own evals. For Claude Fable 5.2, three runs make up the starting comparison. One uses `high`, written out in the request instead of left implicit. Two more use `medium` and `xhigh`. The parameter that takes these values is `effort`, and this sweep is the first step of migrating to Claude Fable 5.2.